**Two ways the wait for a verdict ends**

The last open script closes, or a stop brings the turn to an end. Until one of those happens, a Claude Managed Agents session created with `async_tools={"type": "enabled"}` holds off on judging its result. If three scripts were started and two have finished, the third still delays things. What waits in this way is the outcome evaluation.